Oskar manages identity for a regional university. He has already approved Anthropic's app in the tenant and now wonders what identity the desktop program on staff laptops will sign in with, and whether he has to distribute a secret to each machine.

For the Anthropic-hosted remote Microsoft 365 connector, Claude Desktop on 3P signs in as a public client app that the organization registers itself. The app uses PKCE and needs no secret. In **Entra admin center → App registrations → New registration**, Oskar enters:

- **Name**: `Claude Desktop`, or another name he prefers
- **Supported account types**: *Accounts in this organizational directory only*
- **Redirect URI**: platform *Mobile and desktop applications*, value `http://127.0.0.1/callback`

After selecting **Register**, he notes the **Application (client) ID** and **Directory (tenant) ID** on the overview page. Both are later sent to Anthropic for allowlisting and entered in the Claude Desktop configuration.